**Q: Which key and permission do I need to see Claude Academy course completions programmatically?**

Use an Enterprise Admin API key that has the `read:academy` scope. On December 21, 2026, the Admin API gained an endpoint that lets Claude Enterprise organizations read which members took which Claude Academy courses and who completed them, so you get both enrollment and completion information. Two limits apply. The capability was announced for Claude Enterprise organizations, and the endpoint isn't available to organizations that have HIPAA readiness enabled. Check both conditions before you build a report on this data.